To work out what an existing key can do on the Claude Compliance API, start with how it got its scopes, which the first characters of the key reveal. Scopes picked by hand at creation belong to an Enterprise Admin API key, which begins with `sk-ant-api01-`. When every one of those scopes is a Compliance API scope, the key also goes by the name Compliance Access Key. Scopes determined by the moment of creation belong to a Console Admin API key, which begins with `sk-ant-admin01-`.